**Early customers who have no token to bill with**

A translation service has begun sending each Claude API request with the customer's own token, so that the customer's Claude organization pays. The team notices that its earliest customers have no token of their own, and an engineer asks how their usage can still be charged.

The service uses Linked billing, a beta feature of Claude Platform in which customers pay for a product's Claude usage through their own Claude organization. Those early customers approved only the deprecated scope `org:billing_attribution`. That approval gives a customer no token of their own.

One billing route remains for them: the app's operator service account, the account that the back end authenticates as. The back end should send these customers' requests as that service account. Per-customer tokens require each customer to approve again with `billing:attribution offline_access`, after the app has those scopes and a default workspace.